A TypeScript flashcard generator is meant to pause its queue when the organization reaches its monthly spend cap on the Claude Messages API. The pause branch never runs; the "slow down" branch fires instead.

The order of the checks is the cause. In the Claude Python, TypeScript and C# SDKs, an error class also catches its subclasses, so `RateLimitError` matches `EnforcedSpendLimitReachedError` too. The class for a specific error code has to come first:

```typescript
try {
  await makeCards(); // the app's own Claude call
} catch (err) {
  if (err instanceof Anthropic.EnforcedSpendLimitReachedError) {
    pauseQueue();
  } else if (err instanceof Anthropic.RateLimitError) {
    slowDown();
  } else {
    throw err;
  }
}
```

Python follows the same rule, with `anthropic.EnforcedSpendLimitReachedError` ahead of `RateLimitError`. In C#, `Anthropic.Models.AnthropicEnforcedSpendLimitReachedException` goes before `AnthropicRateLimitException`. Some APIs, such as Claude Managed Agents, return the spend-cap 429 without the code that marks it.